**Writing one wrapper for Claude Fable 5, 5.1 and 5.2. What can I assume is common to all three?**

The base API surface is shared. Thinking is always on, prefill is unsupported, and so are sampling parameters, so leave both out of requests. A response can end with the `refusal` stop reason, which your wrapper should handle. The cache minimum is 512 tokens. All three use the same tokenizer, with 1M context and 128K max output. Default effort on Claude Fable 5.2 is `high`.

The Python SDK can confirm the limits at runtime through the Models API:

```python
m = client.models.retrieve("claude-fable-5-2")
m.max_input_tokens   # context window (int)
m.max_tokens         # max output tokens (int)
```

Don't treat them as fully interchangeable: Claude Fable 5.1 introduced three breaking changes and Claude Fable 5.2 four more.